**Q: I'm new to server-side fallback on the Claude Messages API. If I request Claude Fable 5 and it falls back, will `model` in the response still say `claude-fable-5`?**

No. `message.model` names the model that eventually answered, for example `claude-opus-4-8`. The attempt history lives in `usage.iterations`, one entry per attempt: the Fable 5 attempt has `"type": "message"` and the fallback attempt has `"type": "fallback_message"`. Every entry records its model and four token counts:

```json
"iterations": [
  { "type": "message", "model": "claude-fable-5", "input_tokens": 408, "output_tokens": 0,
    "cache_read_input_tokens": 0, "cache_creation_input_tokens": 0 },
  { "type": "fallback_message", "model": "claude-opus-4-8", "input_tokens": 412, "output_tokens": 264,
    "cache_read_input_tokens": 0, "cache_creation_input_tokens": 0 }
]
```

The feature, which retries classifier-blocked turns on another model, needs the beta header `server-side-fallback-2026-06-01` and runs on the Claude API and Claude Platform on AWS.